Hana administers Salesforce for a logistics company and has been asked to let Claude Tag look up shipping customers' cases. She opens Salesforce and isn't sure what to build first.

The first step for the Claude Tag Salesforce connector is a credential on the Salesforce side. Hana creates a connected app, or alternatively an External Client App, and enables the client credentials flow on it, because that is the OAuth 2.0 flow the connector uses. She then sets a dedicated integration user as the app's run-as user. Claude connects with this credential of its own instead of a person's. Salesforce covers the steps in its guide titled "Configure a Connected App for the OAuth 2.0 Client Credentials Flow." With the app in place, she can gather its key and secret for the Claude Tag connect form.